**Where `defer_loading: true` does not belong**

`defer_loading: true` keeps a tool out of Claude's context until it is found through tool search, a Claude API feature for Claude 4.5 and later models. Two kinds of tools should go without it. The tool search tool itself must never carry the flag. The 3–5 most frequently used tools should also stay non-deferred, so that Claude can call them without searching first. A correct search tool entry in JSON has no such field:

```json
{ "type": "tool_search_tool_bm25_20251119", "name": "tool_search_tool_bm25" }
```